After an acquisition, a property-listing company has one backend calling Claude on Microsoft Foundry and another calling the Claude API directly. Both have Claude write lengthy listing copy into a tool, and the product lead wants agents to watch the text form on screen whichever backend serves them.

Fine-grained tool streaming covers both. It forwards tool input during generation, skipping the server's buffering and JSON validation, and the Messages API offers it for all models on these platforms:

- Claude API
- Amazon Bedrock
- Amazon Bedrock (bedrock-runtime)
- Claude Platform on AWS
- Claude Models on Google Cloud (Anthropic managed)
- Claude Models on Google Cloud (Google managed)
- Microsoft Foundry

Each backend adds `"eager_input_streaming": true` to the user-defined listing tool and streams the request. Since the input arrives unchecked, a response that stops at `max_tokens` can leave a parameter unfinished, and both backends need a guarded JSON parse.